Assumptions and baseline open the report of a Claude API preserved-thinking migration, for models like Claude Fable 5.2 and Sonnet 5.5+ whose thinking blocks are bound to the conversation before them. There are five assumptions: scope, traffic classes, platform and model, enforcement status, and quality bar. The baseline has three measurements: the share of conversations with a break, the distribution of the turn at which the first break occurs, and replayed-thinking coverage, which is how much of the tested slice of conversations replayed thinking.